A developer joining a team needs to learn how the code is organized, which commands to run, which conventions apply, and which errors keep coming up. An AI agent working in the same repo needs that orientation too. In Claude Code, a team supplies it by writing those points into one file that Claude reads whenever a session starts. That file is called CLAUDE.md.